**Our partners keep asking what Harvey's output is actually based on. Does it use our firm's own material, or just general AI knowledge?**

Harvey's Claude Marketplace listing says its work is tied to specific material: "Everything stays grounded in your firm's documents, precedents, and trusted legal sources." That names three bases, the firm's own documents, the firm's precedents, and trusted legal sources. The listing makes this claim in describing Harvey, which is powered by Claude, as a direct path for a team to handle complex legal workflows with purpose-built AI. By the provider's account, then, your firm's own material is part of the basis for what Harvey produces, together with those legal sources.